Someone who wants Claude to evaluate their trading performance on Bitpanda, track asset prices or monitor live crypto markets can find a plugin for those jobs in the Claude plugin marketplace. Its listing says that its skills also let Claude query account data and analyse the user's portfolio. The plugin is called the Bitpanda Claude Plugin, and its tagline reads "Build with Bitpanda".